Months ago, Lena set an environment variable to zero across her university lab's workstations to switch off an early-access Claude Code feature. The machines have since updated, and a student reports that his plugin's code runs just fine.

The variable was `CLAUDE_CODE_ENABLE_FUNCTION_HOOKS`, and the feature is mods, plugins that run code inside Claude Code with the user's permissions. Claude Code v2.1.287 and later pays no attention to that variable whatever its value, so Lena's `0` leaves mods on. She should replace it with the `allowManagedModsOnly` option in managed settings, which makes the built-in guard refuse users' mods:

```json
{
  "pluginConfigs": {
    "cc-plugin-sec-default@builtin": {
      "options": {
        "allowManagedModsOnly": true
      }
    }
  }
}
```